**Saving and activating the Claude LTI Developer Key**

The Claude LTI Developer Key, created in Canvas for the Claude for Education integration, is finished in two actions. First the administrator clicks "Save," which generates a Client ID for the key. Then the administrator toggles the key's state to **On**. The Client ID is used afterward to install the Claude LTI as a Canvas app and to enable the Canvas connector in Claude for Education.